**Best practice check: should my loop keep `remaining` in sync with my own token counter on every request to Claude?**

No, not when you also resend the full conversation history. With task budgets (Claude API beta, header `task-budgets-2026-03-13`), the countdown reflects tokens Claude has processed in the current agentic loop, not tokens you resend. Lowering `task_budget.remaining` on top of full-history resends gives the model an under-reported budget. The countdown then falls faster than it should, and a model such as `claude-opus-5-6` finishes earlier than the budget really allows.

The recommended approach is to choose a generous budget and let the model self-regulate:

```json
{ "type": "tokens", "total": 100000 }
```

With `remaining` omitted, it defaults to `total`.